Type hints are to be used throughout server code, according to the Python MCP Server Implementation Guide, a reference file of the mcp-builder skill in Anthropic's anthropics/skills repository. Its example imports `Optional`, `List`, `Dict` and `Any` from `typing`, then annotates both the parameter and the return value of an async function called `get_user`.

```python
from typing import Optional, List, Dict, Any

async def get_user(user_id: str) -> Dict[str, Any]:
    data = await fetch_user(user_id)
    return {"id": data["id"], "name": data["name"]}
```